Supplemental materials, in the earnings-analysis skill of Anthropic's financial-services repository, are two items that Claude gathers for an earnings update if they are available. The investor presentation is a PDF of the slides management presented during the earnings call, often posted on the investor relations (IR) site alongside the press release. The supplemental data file is an Excel file of detailed metrics that some companies provide; the skill suggests looking for "Supplemental Financial Information" or "Investor Data Sheet".